A roofer wonders why she should read over a description of her best customers when it was built from her own records. The numbers seem to have settled it.

The Ideal Customer Profile guide in the lead-finder skill, part of Anthropic's Small Business plugin, answers with an illustrative HVAC contractor whose export has 340 rows. The profile, a description of the best customers, comes out as commercial property managers with 3+ buildings, inside 25 miles, usually arriving by referral. Shown this, the owner replies: "Right, but property managers with more than about 15 buildings go to the big regional firms. Cap it." The guide says that correction, a cap on customer size, is worth more than the entire enrichment step, and that it only surfaces when the profile is shown back to the owner.